Lena maintains a nightly `claude -p` job on Google Cloud's Agent Platform (Vertex). Its cost jumped after an update, with nothing in the output to explain why. The JSON she passes through `--settings` held an old line that had never done anything:

```json
"fastMode": true
```

Opus 5.5 ignored that line on Agent Platform. Claude Code 2.1.354, released December 21, 2026, added fast mode for Opus 5.6 on Agent Platform and on Claude Models on Google Cloud (Anthropic managed). From then on, the setting ran Opus 5.6 fast on Agent Platform at double the price, in the `global`, `us` and `eu` regions, and `-p` runs showed no notice. Lena removes the line if she doesn't want fast mode.

For interactive work, the release also changed `/fast` in the terminal on Agent Platform to switch to Opus 5.6 where it can run fast.